**Q: So once I've set up Claude for Manufacturing, Claude emails my suppliers and places the order with the winner, right? That would save me a morning.**

No. In the plugin's `supplier-quote-request` skill, Claude is told to draft, track, compute and recommend, while the buyer sends every email and makes the call. The skill says that it "never sends, never awards, and never closes on a quiet supplier." It also states that nothing goes to a supplier, and nothing is awarded or ordered, except by the buyer. What the buyer gets from it is the preparation: email drafts, response tracking, a computed bid comparison and a recommendation with reasons.